**Version control from a coding assistant**

If your code lives in a git repository and you want to know whether Anthropic's coding tool can work with version control, the answer is yes. Git operations are supported in Claude Code. Version control is covered by that git support, while CI/CD pipelines are handled through a different route, the Claude Code integration with GitHub Actions.